**Proxy cuts the connection before the answer starts**

*Streaming from the Claude API works from my laptop. In staging there's a proxy in front, and on long reasoning tasks the connection is closed before any answer text shows up. Should I just retry?*

Look at the timers first. A stream can time out while Claude is thinking, before it starts on the answer, and the timer responsible may belong to your client or to your proxy. Since the problem appears only in staging, the proxy is the likely one.

There are two fixes. You can reset the timer on every event that the stream delivers, not only on answer text, or you can raise the timeout. Check the client's timer as well as the proxy's, because either can end the stream.